A founder building an AI product is unsure whether to start with a cheap model and improve it, or start with the best and trim costs later. Vega, the cyber defense startup profiled in a Claude customer case study, took the second route. Reasoning that a security team will act on has to clear a high bar, so Vega set a baseline of accuracy using the most capable Claude model. It then worked backward, optimizing for cost and efficiency without losing quality.

The deciding factor in choosing Claude was the range of models. Eli Rozen, Vega's Co-founder and CTO, explained: "Claude gives us the ability to work within a single model family and apply the right level of intelligence exactly where it’s needed across Haiku, Sonnet, and Opus."